**Does a regional endpoint on Google Cloud serve Claude Opus 5.6? That's how we reach Claude Opus 4.6 today.**

With Claude Models on Google Cloud (Google managed), regional endpoints don't serve Claude Opus 5.6. Use a global or multi-region endpoint. This step applies when you migrate from Claude Opus 4.6, Claude Opus 4.5, or Claude Opus 4.1.

So your change has two parts: move off the regional endpoint, and set the model ID to `claude-opus-5-6`, a fixed ID with no date suffix or separate alias.

Review the request body too. Among other changes from Claude Opus 4.6, thinking is always on with Claude Opus 5.6, and the model rejects thinking budgets and sampling parameters.